**Our stored ID was wrong on a Claude Enterprise MCP tunnel, yet the connect token does show on the right tunnel's page. Is that enough to skip new credentials?**

Not by itself. With a wrong tunnel ID, you can go directly to deploying the correct value only when all three of these are true:

- This install's connect token is on the correct tunnel's page.
- The install's certificate authority (CA) fingerprint is on that page and isn't revoked.
- Setup never passed with a setup token belonging to another tunnel.

You've confirmed the first, so check the other two. If either fails, get credentials for the correct tunnel before deploying. The simpler case is a wrong domain alone, where the credentials stage is skipped and you move on to deploying the correct value.